**Claude Mythos 5 on bedrock-runtime: compaction or not?**

*Quick check. Amazon Bedrock (bedrock-runtime), Claude Mythos 5, automatic compaction at a token count. Supported?*

Claude Mythos 5 isn't listed there; the Mythos versions with support on Amazon Bedrock (bedrock-runtime) are Claude Mythos 5.2 and 5.1. Threshold compaction, in which the API summarizes older context when input tokens reach a trigger, is a beta feature on this platform and comes through the Messages API only. Besides those two Mythos models, it works with Claude Fable 5.2, 5.1 and 5, Claude Opus 5.6, 5.5, 5, 4.8, 4.7 and 4.6, Claude Sonnet 5.6, 5.5, 5 and 4.6, and Claude Haiku 5.5. Claude Mythos 5 does appear on the separate Amazon Bedrock list.